**Yes or no: is the dreams feature in Claude Managed Agents ZDR-eligible?**

No, with one exception. ZDR stands for zero data retention, and dreams are not eligible for it except when Managed Agents is self-hosted under Legacy ZDR. A dream is the research preview job that reads a memory store plus past session transcripts and writes a new, reorganized memory store. Any workload that depends on ZDR and falls outside the self-hosted Legacy ZDR case cannot use dreams. Sessions are stateful resources, and their transcripts persist until you delete them. The status covers `/v1/agents`, `/v1/sessions` and `/v1/environments`.